**After Claude Platform ships a trace to my monitoring provider, who actually holds that data and decides who can read it?**

Your provider does. Adding an OpenTelemetry destination causes Anthropic to send traces of Claude Platform activity in your organization to the third-party provider's OTLP/HTTP endpoint that you specified, in accordance with your provider terms and access controls. From the point of delivery, the data sits with the service you picked, outside Anthropic. That service's retention controls determine how long the traces are kept, and its access controls determine who can see them, so those are the settings to review on the provider's side.